An app built on the Zoom Windows Meeting SDK may run on the developer's own computer and then not work on the machine it is deployed to. Either of two steps resolves this, according to the deployment guide in the Zoom plugin for Claude: shipping the runtime DLLs along with the app, or making installation of the VC++ (Visual C++) 2019 Redistributable a requirement. The underlying cause is that the target is missing the VC++ redistributable.